**System reminders in Claude Code's bare mode**

System reminders are messages that Claude Code adds alongside your prompts and tool results. Bare mode (`--bare`) leaves them out, so Claude gets the prompts and tool results alone. One consequence is that Claude isn't told when a file that it edited earlier changes on disk. Another is that Claude doesn't receive the list of available skills, even for skills from an `--add-dir` folder. Before v2.1.286, every `--bare` session still sent system reminders.